One test of operating effectiveness typically covers the whole period for a system-enforced control, provided the system configuration has not changed and the test is supplemented by testing of change management IT general controls (ITGCs). Those ITGCs have to be verified as effective, and a changed system means the control is tested again. Design is checked by confirming that the configuration enforces the control as intended. This is the approach to automated controls in audit-support, Anthropic's SOX 404 skill in the finance plugin.